"No run for this day" is the label that the claude-for-manufacturing plugin's pulse day record contract gives to a gap when a day in the window has no record. The pulse day record is the row `morning-plant-pulse` writes for each site and production day, which later runs read to draw the trend. The contract treats a missing record as a different case from a record that exists with `data_complete: false`, where non-null metrics are still plotted and marked partial.